About 10 minutes is usually enough for a Claude Code process from before a restart of the VS Code extension to end. Waiting that long is the fix when no terminal or second window has your conversation open and the extension still treats it as in use. When a terminal does have it, quit `claude` there; when another VS Code window has it, close the conversation in that window. Both cases concern the message `This session is still open somewhere else`.